**When a dangerous `rm` during planning follows `auto` mode rules**

While you are exploring code in Claude Code before making changes, Claude may propose a removal of a critical path, for instance `rm -rf` on your working directory. By default you are prompted to approve it. If the auto mode classifier, the model that checks actions for you, reviews commands during planning and bypass permissions are unavailable, the handling switches to that of `auto` mode. Both behaviors belong to the `plan` permission mode.